**The elements a Claude Code mod can draw, by name**

A Claude Code mod builds its interface from elements, and each one belongs to a group with a shared purpose:

- `Text`, `Markdown` and `Link` show text.
- `Code` shows code and changes.
- `Box` arranges other elements.
- `Button`, `Input` and `Select` take input.
- `Raster`, `Svg`, `Image` and `Client` draw pictures.

That makes twelve elements in five groups. Two of the groups have only one member: `Code` is the single element for code and changes, and `Box` is the single element for arrangement.